**What's the grace period when an MCP tunnel client stops? Default and ceiling, please.**

The default is 60 seconds and the ceiling is 300. In the Claude Enterprise MCP tunnel stack, a tunnel client that is stopping gives its open calls that long to end. On Helm, the value that controls this period is `gateway.drainSeconds`. To allow three minutes, for example:

```yaml
gateway:
  drainSeconds: 180
```

Add the line under the `gateway` key that's already in `values.yaml`. If the key appears twice, Helm keeps only the last block and doesn't warn you. On a running install, apply the change after you edit the file.